**apiCallWithRetry**

`apiCallWithRetry` is a sample JavaScript function in the common-errors reference of the Zoom plugin, in Anthropic's knowledge-work-plugins repository. It handles Zoom error code `201` with HTTP 401, an expired access token, by calling `refreshAccessToken()`, replacing the `Authorization` header and retrying the request once.

```javascript
async function apiCallWithRetry(url, options) {
  try {
    const response = await fetch(url, options);
    
    if (response.status === 401) {
      const error = await response.json();
      
      if (error.code === 201) {
        // Token expired - refresh and retry
        const newToken = await refreshAccessToken();
        options.headers['Authorization'] = `Bearer ${newToken}`;
        return await fetch(url, options);
      }
    }
    
    return response;
  } catch (error) {
    console.error('API call failed:', error);
    throw error;
  }
}
```